**I'm the Salesforce admin and was asked to prep our org for Claude Desktop. A colleague said we need some billing arrangement first, even just to try it in a sandbox. True?**

Your colleague is half right. Salesforce requires usage-based billing for a production org, and it has to be in place first, before you prepare that org for Claude Desktop. A sandbox org doesn't need usage-based billing.

Preparing the org means three tasks: registering Claude Desktop as an agent in Salesforce's Headless Toolkit App, copying the agent's Consumer Key, and activating the **Salesforce** MCP server. You can do all three in a sandbox without the billing step. The requirement applies once you do them in production.